The startup log line `risk_detection.serve stays off` tells you that a self-hosted Claude Managed Agents server has risk detection disabled because of its tenant setup. It appears on a server that is set up for several tenants, or one that is set up to reject calls with no workspace. A separate cause gives the same result in the console: risk detection is also off when the server uses your own authorization service.